The founder of a bookkeeping app wants her copy to welcome first-time users, but a freelancer's draft is full of slang and says very little. She needs a written definition of friendliness that rules this out.

The brand-review skill in Anthropic's Marketing plugin uses "Approachable" as its worked example of a documented voice attribute. Under "We are", it lists friendly, clear, jargon-free, and welcoming to beginners and experts alike. Under "We are not", it lists dumbed-down, overly casual, or lacking substance.

Two sample sentences mark the boundary. The one that fits is "Here's how to get started — it takes about five minutes." The one that breaks the attribute is "Yo! This is super easy, even a noob can do it lol." The founder can give the freelancer this entry, or adapt it, since the slangy draft falls under "overly casual" and "lacking substance".